`->beta` is missing from two clients of the Anthropic PHP SDK through at least version 1.22.0: `MantleClient` for Amazon Bedrock and `Foundry\Client` for Microsoft Foundry. That puts the beta tool runner, `$client->beta->messages->toolRunner()`, out of reach, so tool use with Claude on these clients needs the manual tool loop. Neither client accepts `StructuredOutputModel` classes in those versions either, which means structured output is requested with a raw schema.